Priya runs security operations at a logistics firm, and every quarter she pastes into a spreadsheet the network addresses from which her company's Claude organization may be reached. She also notes by hand whether that restriction is switched on. She wants a script to fetch both answers in one call.

The Get IP Allowlist endpoint of the Claude API does this. A `GET` request to `/v1/organizations/ip_allowlist` retrieves the organization's IP allowlist, meaning its allowed address ranges, and reports whether the list is enforced. The endpoint is in beta, so her script must send the header `anthropic-beta: admin-ip-allowlist-2026-10-22`. The IP Allowlist API is available to Claude Enterprise and Claude Console organizations, but not to organizations managed through a cloud provider.

```bash
curl https://api.anthropic.com/v1/organizations/ip_allowlist \
    -H 'anthropic-beta: admin-ip-allowlist-2026-10-22' \
    -H "Authorization: Bearer $ANTHROPIC_API_KEY"
```